# Decision Guide: Compaction, Tool-Result Clearing or Memory on the Claude API

Three context engineering strategies for long-running agents are often mistaken for one another. Choose among them by asking which problem your agent has.

| What you observe | Strategy | What it does | First-party API feature |
|---|---|---|---|
| Bulky document reads fill the window | Tool-result clearing | Drops old, re-fetchable results and keeps the record that each call happened | Context editing |
| An analytical conversation runs very long | Compaction | Distills the window's contents into a high-fidelity summary | Server-side compaction |
| Knowledge must survive between sessions | Memory | Lets the agent write notes to persistent external storage | Memory tool |

**Is tool output the source of the bloat?** Tool-result clearing is aimed at exactly that. Check the condition first: it is meant for old results that the agent could retrieve again. On Anthropic's API it is one part of the feature called context editing.

**Is the conversation itself too long?** Compaction lets the agent carry on from a summary with minimal performance degradation.

**Does the work span tasks or sessions?** Memory is structured note-taking. Because progress is recorded outside the window, the agent does not have to hold everything in active context.

A single workload can answer yes to all three questions. Consider a research agent that reads a corpus of documents, takes notes and builds on its findings over multiple sessions. Its document reads call for clearing, its extended analysis calls for compaction, and its accumulated findings call for memory.

Anthropic's API provides its own implementation of each strategy, so a team can adopt any of them without building orchestration infrastructure.